**`aws_iam_role_policy.verify`**

`aws_iam_role_policy.verify` equips the verify role, which "Test setup" and later checks use, in the Amazon S3 Terraform setup file for Enterprise Frontier Safeguards (EFS). Under `verify/*` and `safeguards-data/verify/*`, the role can put probe objects, get them, delete them, delete versions permanently and list versions. `ReadBucketConfiguration` lets it read the bucket's configuration. It may call `kms:GenerateDataKey` and `kms:Decrypt` on the bucket's key only when the call passes through S3, a limit set with `kms:ViaService`.